**Worked example: from a failed refresh to a working token**

An application runs Claude Managed Agents (beta) sessions for Alice. Her vault, the container for her third-party credentials, has an `mcp_oauth` credential with OAuth tokens for an MCP server. The application subscribes to the webhooks `vault.archived`, `vault.deleted`, `vault_credential.archived`, `vault_credential.deleted` and `vault_credential.refresh_failed`, and the last one has just fired.

The Python handler asks why:

```python
validation = client.beta.vaults.credentials.mcp_oauth_validate(
    credential.id,
    vault_id=vault.id,
)
```

This method corresponds to `POST /v1/vaults/{vault_id}/credentials/{credential_id}/mcp_oauth_validate` and is named `mcpOAuthValidate` in TypeScript. The response reads:

```json
{
  "type": "vault_credential_validation",
  "credential_id": "vcrd_01ABC...",
  "vault_id": "vlt_01XYZ...",
  "validated_at": "2026-04-29T17:12:00Z",
  "has_refresh_token": false,
  "status": "invalid",
  "mcp_probe": {
    "method": "initialize",
    "http_response": {
      "status_code": 401,
      "content_type": "application/json",
      "body": "{\"error\":\"invalid_token\"}",
      "body_truncated": false
    }
  },
  "refresh": {
    "status": "no_refresh_token",
    "http_response": null
  }
}
```

In `mcp_probe`, the handshake failed at `initialize` with a 401. In `refresh`, the attempt found no refresh token. The top-level `invalid` covers a lost grant or a 4xx rejection of the refresh, and it calls for prompting Alice to re-authorize. Had it been `unknown` (a 5xx, 429 or network failure), the handler would wait and retry. A `valid` result would need no action.

After Alice re-authorizes, the application stores her new tokens on the existing credential:

```python
client.beta.vaults.credentials.update(
    credential.id,
    vault_id=vault.id,
    auth={
        "type": "mcp_oauth",
        "access_token": "xoxp-new-...",
        "expires_at": "2099-12-31T23:59:59Z",
        "refresh": {"refresh_token": "xoxe-1-new-..."},
    },
)
```

Her running sessions receive the new tokens through periodic re-resolution, without being restarted.